Mei, a software architect, has written guidance that helps Claude Code answer questions about her system. Most colleagues ask where to add a component, and only a few need her long explanation of the design, yet it all sits in one growing file.

Her guidance is an Agent Skill, and the technique that fits is progressive disclosure. She keeps the essential instructions in SKILL.md, moves detailed reference material into separate files, and links to them from SKILL.md with clear instructions about when to load each one. Claude then reads `architecture-guide.md` only when someone asks about system design, and never loads it for a question about where to add a component. The context window holds something like a table of contents rather than the entire document.

As a rule of thumb, SKILL.md should stay under 500 lines. Beyond that, Mei should consider splitting content into reference files.